**The deprecated `id` field of `BetaManagedAgentsDeletedMemoryStore`**

`id` is a deprecated string field of `BetaManagedAgentsDeletedMemoryStore`, the confirmation that the Claude API returns from the beta endpoint `DELETE /v1/memory_stores/{memory_store_id}`. It contains the deleted memory store's ID, a `memstore_...` identifier, which is the same information that `memory_store_id` carries. Code should read `memory_store_id` instead of `id`.